**One tool is turned away, another gets through**

In a session's event stream, an attempt to modify a file under `/mnt/memory/user-preferences/` with `write` is refused, yet a shell command run through `bash` then changes the same file on disk. `edit` would have been refused just as `write` was. This split is expected in Claude Managed Agents self-hosted sandboxes (beta), and the shell's change never reaches the store. It identifies a memory store that was attached with `access: "read_only"`.